**Q: Customer-held EFS bucket is set on the profile, but nothing shows up in it. Ideas?**

Look at the project sending the traffic. For Enterprise Frontier Safeguards (EFS, in beta) on Claude Models on Google Cloud (Google managed), an end customer who holds their own key and bucket needs their Messages API requests sent from projects that meet two conditions: no EFS bucket is set on them, and no other organization uses them for EFS. If either condition is broken, the requests might fail, or the customer's data might never reach their bucket.

The project where your platform saved its own bucket must not send these requests. Ask your Anthropic account team to set up the sending projects for that customer.